**Glossary: billing terms for Resumable Messages**

These entries apply to Resumable Messages on Claude Platform, a beta feature (header `resumption-2026-10-08`) in which one turn can pause and continue over several requests.

**Turn.** All the requests that together produce one response. A turn has no flat price. The API charges every request of the turn that it serves, and that includes retries. Each model's rates are listed in model pricing, and cloud platform pricing covers the cloud platforms.

**Resuming request.** A request that continues a paused turn. Whatever earlier output the model sees on this request is billed as input.

**`output_tokens`.** The count of generated output. A piece of output is never counted here a second time.

**Incomplete block.** The content block that was unfinished when the turn paused. On the resuming request it counts toward `input_tokens`.

**Complete blocks.** Blocks that were already finished. When prompt caching is in use, those up to a cache breakpoint are counted as cache writes or cache reads.

**Lookback window.** A prompt caching window that matters as the turn lengthens. Earlier output added to the prompt can push the last cache write outside it, and the result is another cache write.

**Replay.** What the API does with the incomplete block on a resuming request. If the request is refused after the replay has begun, you still pay for the request's input and for any new output. The rates for a refusal partway through the response apply, and the refusal category makes no difference.